A new engineer at a brewery inherits the VM that connects the fermentation-monitoring MCP server to Claude. The handover note says only "export the token before starting," and he cannot tell where the value comes from.

For a Docker Compose deployment of MCP tunnels on Claude Platform (research preview), the answer depends on how the tunnel was installed. In the programmatic-access flow, a `setup` service authenticates through Workload Identity Federation, and the token is read from a file in the `mcp-tunnel/` directory:

```bash
export TUNNEL_TOKEN=$(sudo cat data/tunnel-token)
```

The manual flow has no `setup` service. There, `TUNNEL_TOKEN` is the value copied from the Claude Console: on the tunnel detail page, the eye icon next to **Token** fetches it and the copy icon copies it.

```bash
export TUNNEL_TOKEN='eyJ...'
```

Checking `docker-compose.yaml` for a `setup` service shows him which flow he has.